Whether a file that the agent removes from its local memory copy also disappears from the memory store is configurable in self-hosted Claude Managed Agents (beta), through the `EnvironmentWorker` option `memory_sync_deletions` (TypeScript: `memorySyncDeletions`; Go: `MemorySyncDeletions`). The pace of syncing is configurable too. After every call to a tool running in your sandbox, rather than on a timer, the worker looks at whether the minimum gap between syncs has passed. That gap is 15 seconds unless you change `memory_sync_interval` (TypeScript: `memorySyncIntervalMs`; Go: `MemorySyncInterval`).